The gap-surfacer skill in Anthropic's claude-for-legal regulatory-legal plugin puts a confirmation step in front of every Slack message, whether it is an assignment notice, an overdue reminder, a bulk notification or a status report. Claude is told to show the user the exact message and its recipients with the line "I'm about to send this to [N] people: [preview]." It must then wait for an explicit yes. A scheduled cadence, a batch, or the fact that the message was sent yesterday does not waive the step.